**Deciding whether the intervention caused an adverse event**

When an investigator is unsure whether a study intervention caused an adverse event, the rating to use is "Possible" or "Probable," and the reasoning must be documented for every event. Possible fits a reasonable temporal link with other factors in play, and Probable fits cases where alternatives are less likely. The ends of the range are Not Related (other causes clearly explain it), Unlikely (alternatives more likely) and Definite (clear timing, known pattern, no other explanation). These five levels form the attribution scale in Anthropic's clinical-trial-protocol skill, in the anthropics/healthcare repository.